**The Workflow Improvement Planner in Claude.ai**

Claude Academy's "Workflow improvement planner" is an Operations use case for Claude.ai that takes about 15 minutes. It is aimed at nonprofits: Claude helps them turn process pain points into structured improvement plans, then design AI-powered solutions that save time and increase capacity.

The method has three stages. First, the user asks Claude to create an artifact, in this case a fillable planning template that Claude builds in the conversation. Second, the user works through the template thoughtfully to capture the workflow challenge. Third, the user brings the completed template back to Claude, which designs a solution fitted to the organization's needs and constraints. Claude therefore appears at both ends of the process, writing the questions at the start and working from the answers at the finish.

In the Claude Academy example, the artifact that Claude produced was a multi-step form called the Nonprofit Workflow Improvement Assessment. It had 10 sections:

1. Identification
2. Current state
3. Challenges
4. Inputs/outputs
5. Constraints
6. Technical details
7. Decision points
8. Metrics
9. Additional context
10. Review

The example form tracked completion with a visual progress bar and a percentage, and back and continue buttons moved the user between sections. Some fields were conditional: selecting a checkbox revealed a text field. An export function linked the second stage to the third by generating a formatted prompt from everything entered, which the user could copy or download and then give to Claude for workflow improvement recommendations.